Five Google Cloud IAM permissions share the `messageBatches` prefix on Claude Models on Google Cloud (Anthropic managed). Admin, User and Viewer below mean `roles/claude.admin`, `roles/claude.user` and `roles/claude.viewer`.

| Permission | Covers | Roles |
| --- | --- | --- |
| `messageBatches.create` | `POST /v1/messages/batches` | Admin, User |
| `messageBatches.cancel` | `POST /v1/messages/batches/{message_batch_id}/cancel` | Admin, User |
| `messageBatches.delete` | `DELETE /v1/messages/batches/{message_batch_id}` | Admin, User |
| `messageBatches.get` | a batch's metadata and results | Admin, User, Viewer |
| `messageBatches.list` | `GET /v1/messages/batches` | Admin, User, Viewer |